To gain organization-administration access in the `ant` CLI for the Claude API without breaking ordinary commands, a login needs `org:admin` on top of its usual OAuth scopes. It should also go straight to Anthropic's host when `ANTHROPIC_BASE_URL` points at a gateway or proxy. With version 1.39.0 or newer, the flags `--admin` and `--base-url` cover those two needs:

```sh
ant auth login --profile admin --admin --base-url https://api.anthropic.com
```

One exception applies: a profile whose stored scope is only `org:admin` does not end up with working non-admin commands this way.